**Google-managed Claude and end-customer ZDR: what should I know up front?**

*Newcomer:* We serve customers through Claude Models on Google Cloud (Google managed). Some will apply to Anthropic for zero data retention (ZDR). What's different about projects?

*Answer:* Three points. You need linked Google Cloud projects, and you can't unlink them yourself, so choose carefully. ZDR can cover an entire project, which is why you must keep it off the project serving end customers Anthropic hasn't approved. For the same reason, ask your account team how to send approved customers' traffic rather than designing that routing alone. Reach them before accepting the Platform Zero Data Retention terms, since access might need setting up first.